A dependency-update service opens pull requests in Mei's github.com repository every week, and she patches their failing checks by hand. She wants Claude to take them on.

PR Steward, the Claude Code feature that works on pull requests, can do so, but it commented `PR Steward didn't start: a bot opened this pull request`. On github.com it handles another service's bot only when the `steward:` block in `.claude/skills/steward/SKILL.md` lists that bot.

Mei lists the bot on the default branch and asks an Owner to check that the repository's **Steward** setting is **On** or **On (including drafts)**. If the repository had no `steward:` block until now, she waits up to an hour. Then she comments `@claude steward` from an account with write access. On GitHub Enterprise Server, or when `claude[bot]` opened the pull request, she fixes failing checks herself.